**Reply to a teammate: Fable, Mythos and `bedrock-runtime`**

You asked two things about on-demand compaction, the beta feature that makes Claude return a summary of a conversation when our code requests one: whether Fable and Mythos models support it, and what changes on Amazon Bedrock's `bedrock-runtime`. I'll take them separately.

On models, three Fable versions support the feature: `claude-fable-5`, `claude-fable-5-1` and `claude-fable-5-2`. Four Mythos models do as well: `claude-mythos-preview`, `claude-mythos-5`, `claude-mythos-5-1` and `claude-mythos-5-2`.

The trigger is a small addition to a request. Send the conversation in its present state, add the `compaction` parameter, and include the `compact-2026-09-04` beta header. On the Claude API, a body for `claude-fable-5-2` looks like this:

```json
{
  "model": "claude-fable-5-2",
  "max_tokens": 16000,
  "messages": [
    { "role": "user", "content": "List the tables for a library catalog." },
    { "role": "assistant", "content": "Book, Author, Copy, and Loan." }
  ],
  "compaction": { "type": "summarize" }
}
```

The beta header isn't visible there because on the Claude API it is sent as a header, outside the body.

On `bedrock-runtime`, on-demand compaction is available in beta through the InvokeModel API, so that is the operation to call. The `compact-2026-09-04` beta is sent in the request body on that path. If you start from our Claude API client, the code that sets the beta is the part to rework.